A compliance counsel at a logistics company has tried news alerts before and stopped reading them, because something new arrived every morning. She wants a monitoring tool that first learns what she cares about.

The Regulatory Counsel Plugin (`regulatory-legal`, in the anthropics/claude-for-legal GitHub repository) addresses this concern in its setup skill, `/regulatory-legal:cold-start-interview`. The skill tells Claude to open the interview with these words:

> I'm going to watch your regulators and tell you when something moves. But "something moves" happens daily. I need to know what actually matters to you so I'm not crying wolf.

Regulators publish constantly, and most of it does not concern any one user. The interview therefore learns which regulators to watch and what "material" means to her, so that the monitor surfaces signal instead of noise.